**Support reply: usage reporting on Claude Platform on AWS**

Hello,

You asked three things about the Usage and Cost Analytics API (beta), whose endpoints are `/v1/organizations/analytics/usage` and `/v1/organizations/analytics/cost`.

*"One of our workspaces is missing from the totals."* On Claude Platform on AWS, a request sees only the workspaces in the region of the endpoint that receives it. Query each region in which you have workspaces and add up the results. The calls are authorized by the IAM actions `ListAccountUsage` and `ListAccountCost`.

*"We want December 2025."* These endpoints can't return it. `starting_at` is required, and it must fall on or after 2026-01-01 and within the last 456 days. Two legacy Admin API reports, `GET /v1/organizations/usage_report/messages` and `GET /v1/organizations/cost_report`, have no date floor, but only Claude Console organizations have both, and Claude Platform on AWS has neither. For 2026 dates, split long periods into requests of 31 days or less (24 hours or less with `time_bucket_width=1m`).

*"A colleague sees this morning's tokens within the hour."* Your colleague is probably on a platform that has the legacy `usage_report/messages`. With `bucket_width=1h` or `1m`, it trails by about 30 minutes and shows each bucket after the bucket ends; with `1d` it stops at the last UTC midnight, as the daily `cost_report` does. That route isn't open on AWS. For today's dollars, everyone depends on `/analytics/cost`, which is complete up to the `data_refreshed_at` value in its response.